**Q: So if I turn `Cross-matter context:` on in the regulatory-legal plugin, every skill starts loading all my matters automatically?**

It doesn't work that way. The `Cross-matter context:` flag lives in the practice-level CLAUDE.md of the regulatory-legal plugin, part of the anthropics/claude-for-legal repository. When it is `on`, the matter-workspace skill permits a skill to read files across matter folders only when you explicitly ask for that. The example request it gives is "compare our position on liability caps across the last five vendor matters". Without a request for a cross-matter view, the default is still to load only the active matter, which is the one named on the `Active matter:` line.